**Bedrock request rejected after turning on update text**

A team calling Claude Opus 5.6 through Amazon Bedrock (bedrock-runtime) sets thinking `display: "updates"` to read progress updates, the notes Claude writes between tool calls, and gets a 400 `invalid_request_error`. An unrecognized `display` value produces that same error, so a typo and a missing beta look alike. With the spelling confirmed, the place to look on bedrock-runtime is the request body, whose `anthropic_beta` array must include the beta name:

```json
"anthropic_beta": ["thinking-display-updates-2026-08-18"]
```